To send one Claude API request with a token from a Go client that holds a key, Anthropic Go SDK v2 needs only the per-request credential, which substitutes for the client's during that call. The extra `option.WithHeaderDel("X-Api-Key")` can be dropped:

```go
client.Messages.New(ctx, params, option.WithAuthToken(token))
```

Explicit choices also prevail at construction. Under v1, `ANTHROPIC_API_KEY` or `ANTHROPIC_AUTH_TOKEN` overrode `WithConfig`, `WithProfile` and `WithFederationTokenProvider`. Under v2, no credential comes from the environment or disk once a single credential option reaches `anthropic.NewClient`.